**Q: Is there any way to measure how often developers accept what Claude Code proposes versus turning it down?**

The `tool_actions` field does that. It appears in each record of the Claude Code Usage Report, from the Claude API's beta endpoint `GET /v1/organizations/usage_report/claude_code`. It is a map keyed by tool type, and every entry has two numbers: `accepted`, the tool action proposals the user accepted, and `rejected`, the proposals the user rejected.

```json
"tool_actions": {
  "edit_tool": {
    "accepted": 25,
    "rejected": 3
  },
  "write_tool": {
    "accepted": 8,
    "rejected": 0
  }
}
```

The values are counts rather than percentages. To get an acceptance rate for a tool, divide `accepted` by the sum of `accepted` and `rejected`. Here `edit_tool` had 25 of 28 proposals accepted.